Suppose a JSON object with an `rvc_` ID, a status of `open` and no closing reason shows up in your Case bucket:

```json
{"schema_version": 1, "id": "rvc_...", "status": {"type": "open"},
 "created_at": "...", "updated_at": "...", "workspace_id": "wrkspc_...",
 "policy_categories": ["cyber"], "enforcement_action": null,
 "transcripts": [{"item_id": "msg_...", "object_key": "transcripts/flagged/..."}],
 "derived_data_object_keys": []}
```

Anthropic has just asked your team to look into the messages it lists. Don't expect `status.reason` yet, because only a closed file carries it, and let your code tolerate extra fields, since a later `schema_version` can introduce them. The object, shown here with values shortened, is a newly sent Safety Case file from Enterprise Frontier Safeguards (beta).